`mcp_server_url` and `secret_name` are the two keys that identify vault credentials in Claude Managed Agents (beta), where a vault holds one end user's credentials. All three MCP types (`mcp_oauth`, `static_bearer` and `wag`) use `mcp_server_url`. At session runtime, the token is injected automatically once the agent connects to a server at that URL. The `environment_variable` type uses `secret_name` instead, and its value is the name of the environment variable, such as `NOTION_API_KEY`.